When a credit union merges two back-office teams, it retires one accounting code. A developer worries that relabeling the claude.ai projects will alter the quarterly Claude spending statements already sent out, and considers saving frozen copies first.

Relabeling won't shift those numbers between codes. The label is a project tag, and the Usage and Cost Analytics API's reports by project tag (beta, Claude Enterprise only) count usage toward the value in place when the usage occurred. If a project's `cost_code` changes from `CC-4410` to a new value, everything used before the change remains under `CC-4410`, and only later usage goes to the new value. Removing the tag behaves the same way: earlier usage keeps its earlier value, and later usage shows `null`. A report grouped by project and tag that spans the change can therefore list one project on two rows.